**`client.beta().organization().retrieve()` in the Anthropic Rust SDK**

`client.beta().organization().retrieve(OrganizationRetrieveParams)` is the beta method in the Anthropic Rust SDK (anthropic-sdk-rust) that fetches the organization resource. It sends `GET /v1/organizations/me`, a fixed path that ends in `me` and contains no organization ID placeholder. Awaiting the call returns a `BetaOrganization`. This `retrieve` is called directly on `client.beta().organization()`, with no further nested accessor.

```text
client.beta().organization().retrieve(OrganizationRetrieveParams)
    GET /v1/organizations/me  -> BetaOrganization
```